**Letting a Claude Enterprise role search Jira and nothing more**

To give a team search-only access to Jira on a Claude Enterprise plan, an admin edits the team's custom role so that the `search_issues` tool is at "Needs approval" and all remaining Jira tools are at "Blocked." The third choice available for any tool is "Always allow." These per-tool rows appear only after the Jira connector's dropdown on the role's Connectors tab is switched to "Custom," the level meant for granting part of a connector. Members who also hold a role with broader Jira access keep that broader access.